A fund partner is thinking ahead to the eventual sale of an IT services firm and asks what, besides higher earnings, could change how buyers value it. The value-creation-plan skill in Anthropic's anthropics/financial-services repository (private-equity plugin) has a lever category for this, headed "Strategic / Multiple Expansion", where the multiple is the valuation placed on each dollar of earnings. It lists five levers. Platform building uses add-on acquisitions and tuck-ins. The recurring revenue shift moves the business from project revenue to recurring or subscription revenue. Market positioning covers category leadership and brand building. Management upgrades are key hires to professionalize the business. ESG/governance covers board formation and reporting improvements. For a services firm that bills project by project, the recurring revenue shift is the lever that addresses that model directly, and Claude works through it alongside the other four.